Claude Managed Agents memory stores, which keep documents across sessions, are in beta on the Claude API, Amazon Bedrock, Claude Platform on AWS and Claude Models on Google Cloud (Anthropic managed). The last two exclude sessions on self-hosted environments. Supported models:

- Haiku: `claude-haiku-4-5-20251001`, `claude-haiku-5-5`
- Sonnet: `claude-sonnet-4-6`, `claude-sonnet-5`, `claude-sonnet-5-5`, `claude-sonnet-5-6`
- Opus: `claude-opus-4-5-20251101`, `claude-opus-4-6`, `claude-opus-4-7`, `claude-opus-4-8`, `claude-opus-5`, `claude-opus-5-5`, `claude-opus-5-6`
- Mythos: `claude-mythos-preview`, `claude-mythos-5`, `claude-mythos-5-1`, `claude-mythos-5-2`
- Fable: `claude-fable-5`, `claude-fable-5-1`, `claude-fable-5-2`